Each entry in `outcome_evaluations`, a list on the Claude Managed Agents (beta) session object, holds an `outcome_id` such as `outc_01a...` and a `result` such as `satisfied`. An outcome is a goal that a separate grader scores against a rubric, and this list exposes its status to a client that polls the session. Polling it is the alternative to watching the event stream for `span.outcome_evaluation_end`, and either route gives the outcome's status.